Every morning a vineyard's frost-alert service starts one conversation per field block, forty in all, and each start reassembles the same model name and instructions in Python. The Claude Agent SDK works that way: a `ClaudeAgentOptions(...)` object (`options` in TypeScript) is constructed per run.

Claude Managed Agents, in beta under the header `managed-agents-2026-04-01`, separates setup from conversations. The agent (the saved configuration) and the environment (the sandbox settings) are each created a single time, and all forty sessions point to them.

```python
from anthropic import Anthropic

client = Anthropic()

agent = client.beta.agents.create(
    name="frost-agent",
    model="claude-opus-5-6",
    system="You write short frost alerts.",
)
environment = client.beta.environments.create(
    name="frost-env",
    config={
        "type": "cloud",
        "networking": {"type": "limited", "allow_package_managers": True},
    },
)

sessions = [
    client.beta.sessions.create(
        agent={"type": "agent", "id": agent.id, "version": agent.version},
        environment_id=environment.id,
    )
    for _ in range(40)
]
```

On Amazon Bedrock some migration steps differ, so read Claude Managed Agents for Amazon Bedrock first.